**Does using an output style in Claude Code cost more tokens?**

It can add to both input and output. An output style is a set of instructions for Claude's role, tone, and response format, and those instructions count as additional input tokens. Prompt caching lowers that cost once the first request of the session has gone through.

On the output side, the style you choose matters. The built-in Explanatory style adds short `Insight` blocks explaining the choices behind the code, and the built-in Learning style includes those blocks and also asks you to write some code yourself. Both are designed to give longer responses than Default, the mode with no style selected, so they raise your output token count.